**High-effort code reviews in a background agent**

Running a review in a background agent used to apply to only some effort levels in Claude Code. Version 2.1.232, released on August 13, 2026, extended it to the high, xhigh and max levels, matching the behavior that the remaining levels already had. The command affected by this change was `/code-review`.